# Troubleshooting: a project file ID returns 404 in the Compliance API

**Applies to:** Claude Enterprise organizations reading claude.ai projects with a Compliance Access Key that has `read:compliance_user_data`, for projects in the new projects experience. In that experience a project is one ongoing conversation coordinated by Claude, and it reports `is_coordinated` as `true`.

**Symptom:** A file ID that worked earlier now produces a 404.

**Possible cause: the file was saved again.** Files in these projects receive a fresh ID on every save, and the older ID starts returning 404. The file can still be there under its new ID, so don't record it as gone on the strength of that response.

**Fix:** Call List project attachments again and read the current ID.

```bash
curl --fail-with-body -sS -G \
  "https://api.anthropic.com/v1/compliance/apps/projects/$PROJECT_ID/attachments" \
  -H "x-api-key: $ANTHROPIC_COMPLIANCE_ACCESS_KEY" \
  -H "anthropic-version: 2026-10-21"
```

If the file isn't on the first page, keep going. Supply the response's `next_page` value as the `page` parameter, and repeat until `has_more` comes back `false`.

**Not the cause: the `chan_` prefix.** New-experience project IDs start with `chan_`, while classic projects, which bundle chats, use `claude_proj_`. No conversion is needed. Among the chat, file and project endpoints, each one that reads a project by ID takes either form, so `$PROJECT_ID` above can hold a `chan_` value as is.

**If the whole project is missing:** A user may have deleted it. Once that happens to a new-experience project, the API returns neither the project nor its files, and the project's sessions are deleted along with it. A classic project deleted by a user behaves differently: it keeps its place in the list, and `deleted_at` is populated.